# Devices after a Claude Enterprise sign-out: what changes and what remains

A device such as a phone or laptop is connected to a person's Claude account in several distinct ways. The Admin API sign-out for Claude Enterprise, `POST /v1/organizations/users/{user_id}/sign_out` (in beta), treats each connection differently.

A **sign-in session** keeps the person signed in on a browser or device. The request ends all of them.

A **trusted device** is a browser, computer, or phone that the person registered as trusted for sensitive actions. Every one loses that status, and the person has to register each again.

A **skipped second step** is recorded for each browser where the person chose to skip Claude's two-step verification. The request clears this record, so the next sign-in on that browser asks for the second step.

A **push-notification registration** is what Claude holds in order to notify a phone, desktop app, or browser. The request removes these, and Claude stops sending notifications to those devices. Removal is asynchronous. It usually finishes within a minute, and in rare cases it takes longer.

Two qualifications apply to these effects. A 200 response confirms neither the cleared verification record nor the removed registrations. In addition, sessions, trusted devices, and push-notification registrations belong to the account rather than the organization, so the person also sees the change in their other organizations and on any individual plan.

Other things on a device are untouched. Nothing already stored on it is deleted. A computer linked to Cowork remains linked. API keys continue to work, and that includes Admin API keys the person created. For a lost laptop, then, the sign-out ends its Claude sessions and its trusted status but does not erase what is saved on it.